**Where Cowork in Claude Desktop gets its skills, plugins, and connectors**

A skill or plugin kept only in the Claude Code CLI's `~/.claude` directory isn't what Cowork draws on. Cowork, which handles longer agentic work in the Claude Desktop app, reads a configuration that syncs through your claude.ai account. That same configuration is where connectors, skills, and plugins are managed together in Desktop, and you reach it by clicking **Customize** or **Plugins** in the sidebar.